**Q: Resuming a session I started with `--agent`. Pass the flag again?**

A: Not on Claude Code 2.1.32 or later. That release, dated February 5, 2026, updated the `--resume` flag, which continues an earlier conversation, so that it re-used by default the `--agent` value specified in the previous conversation. If you launched the original session with a particular agent, resuming picks up the same one without you repeating it:

```bash
claude --resume
```

Scripts or aliases that repeat the same `--agent` value on every resume, only to keep that agent selected, duplicate what 2.1.32 made the default.